**Worked example: sizing a pass-rate eval for a prompt change**

A team wants to compare two system prompts for a Claude application. Their eval, a case set scored pass or fail by a grader, has 25 cases, and the baseline ran each case twice. The baseline pass rate is 70%, the ceiling is 100%, and the team would ship a new prompt for a gain of 10 points or more.

For a pass rate, the noise floor (the amount of apparent difference that chance can produce) is approximately `1/sqrt(n·R)` for n cases and R reps:

```python
from math import sqrt

def noise_floor_points(n, reps):
    return 100 / sqrt(n * reps)

noise_floor_points(25, 2)    # about 14
noise_floor_points(100, 2)   # about 7
```

The current design gives about ±14 points. Headroom, the ceiling minus the baseline, is 30 points, so the floor fits under it. The smallest shippable gain is 10 points, and 14 exceeds that. Failing either comparison is enough, so this eval lacks the resolution for the decision.

Four levers are available, listed from the cheapest up. The team can add reps, which go further in a paired design. They can add cases. They can replace the binary metric with a pairwise or continuous one. Finally, they can iterate on only the discriminating cases and confirm on the full set at the end.

Growing to 100 cases at 2 reps brings the floor to about ±7, below the 10-point threshold. Because the approximation depends on the product n·R, case count and rep count are two knobs on one dial. The team should have budgeted both together when the set was first sized.